Two shift supervisors at a customer support center both set out to add the same new hire to the center's organization on Anthropic's Claude API. Yusuf goes second, and his attempt fails with HTTP status 400 and the code `invite_already_exists`.

Within the organization Invites resource, this code means that a pending invite already exists for the email address. His colleague's earlier invite is still pending, which explains the refusal. The error message names the invite, so Yusuf can tell which one is involved. Two endpoints act on a single invite by its ID:

```
GET    /v1/organizations/invites/{invite_id}
DELETE /v1/organizations/invites/{invite_id}
```

Get Invite retrieves the invite, and Delete Invite deletes a pending invite. The code differs from `already_member`, which applies when the address already belongs to a user in the organization.